**Q: How much AI-assisted work at Anthropic was stuff nobody would have done without AI?**

About 27%, according to Anthropic's internal research as cited in the company's 2026 Agentic Coding Trends Report. That share of AI-assisted work consisted of tasks that wouldn't have been done otherwise. The report gives three kinds of examples: scaling projects, building nice-to-have tools like interactive dashboards, and exploratory work that wouldn't be cost-effective if done manually. The figure appears in the report's discussion of Trend 6, where Anthropic suggests that AI increases productivity primarily through greater output volume and not just through speed.